The "Causes found" table in a Claude API preserved-thinking migration report lists the edits to earlier conversation content that invalidate `thinking` blocks on models such as Claude Fable 5.2 and Claude Mythos 5.2. Its required columns are:

`Pattern | Site (file:line) | Traffic class | Deliberate? | Conversations affected | First-break turn | Reasoning lost (turns)`

The table carries the caption "ranked by reasoning lost", so the cause that costs the most turns of reasoning appears first.